Approval-free tools are the right equipment for an agent used in a scheduled deployment, which starts it at set times on a self-hosted Claude Managed Agents server. A scheduled run can stop to wait for a person, and a wait for approval can hold a worker for an hour. Pair those tools with a statement in the run's first message that nobody is there to answer questions.